The nightly job that feeds Zoom data into an operations manager's dashboard failed, and the on-call administrator finds this line in the log:

```
Access token is expired
```

An access token is the credential that an app sends with its Zoom REST API calls, and this message says the one in use has run out. The Zoom plugin in Anthropic's knowledge-work-plugins repository addresses the error in its REST API troubleshooting guide, `common-issues.md`. The fix it gives is to refresh the token or to request a new S2S (server-to-server) token.

The administrator should therefore get the job a current token by one of those two routes. The guide treats this separately from the error `does not contain scopes`, whose fix is adding scopes in Marketplace. For more on tokens, it points to `token-scope-playbook.md`.